**How to read a Worker Classification Analysis**

Running `/employment-legal:worker-classification`, a skill in the employment-legal plugin of Anthropic's claude-for-legal repository, produces a document titled "Worker Classification Analysis" for a proposed engagement. Work through it in this order.

1. **Confirm the opening details.** Under a work-product header that differs by user role, the document lists the proposed arrangement, jurisdiction, purposes and tests applied.
2. **Check the reviewer note's Sources line.** The skill requires a pre-flight check for a reachable legal research connector (Westlaw, CourtListener or a firm-configured research MCP). When none is configured or none returned results, the Sources line says so. There is no separate banner, and `[model knowledge — verify]` tags remain beside each affected citation.
3. **Read Bottom line.** It says the company can proceed, must fix something first, or should stop, with a one-sentence reason. Classification and Test results follow.
4. **Spend the most time on Gap analysis.** The skill treats this as its most important output, a comparison of the structure you intended with what the researched tests say the arrangement is. 🔴 signals a significant misclassification risk, tied to cited test language. 🟡 is a weaker point that does not disqualify alone but raises risk alongside other factors. ✅ supports your intended classification.
5. **Read Escalation**, which says none is needed or names whom to escalate to and why.
6. **Act on Next steps.** For a confirmed W-2 employee, run `/employment-legal:hiring-review` to cover the offer letter, restrictive covenants and jurisdiction-specific requirements. A confirmed independent contractor skips offer letter review, but the written agreement should carry terms supporting that status before work starts. For an agency or vendor engagement, coordinate the worker agreement with that entity; hiring review is not needed.